**Q: Does turning off Security posture delete our attestations?**

No. When Security posture is turned off, or is not available to your organization, Anthropic continues to store each attestation's fields (the control, value, dates and attesting account) and its comment (the written answer saved with it). An attestation is the record of how your organization stands on a security control.

What you lose is access through the page. For as long as the feature is off or unavailable, nobody can view attestations or comments on the Security posture page in claude.ai, and nobody can clear them there either.